**Adding MCP support to a Gradle Kotlin project**

A Kotlin project that will act as a Model Context Protocol (MCP) server needs the SDK in its Gradle build file, `build.gradle.kts`. The file lists `mavenCentral()` under `repositories` and holds the version in a variable, which the MCP weather server tutorial defines as `val mcpVersion = "0.16.0"`. To see the latest releases, visit https://github.com/modelcontextprotocol/kotlin-sdk/releases. The line under `dependencies` that brings in the MCP Kotlin SDK is:

```kotlin
implementation("io.modelcontextprotocol:kotlin-sdk:$mcpVersion")
```